**Q: I cover a lot of issuers and can't keep up with the news flow, the filings and the broker notes. Is there a pre-built Claude agent for finance that watches all that?**

Market researcher matches that need. It tracks sector and issuer developments, and it synthesizes news, filings, and broker research. It also flags items for credit and risk review. Anthropic lists Market researcher under research and client coverage, one of two groups in its ten pre-built finance agent reference architectures. These are templates that package the skills, tools, and data connections a workflow needs, and a firm can customize each one to its data sources, modeling standards, and review steps.